The audit checklist of Anthropic's eval-audit-and-sweep skill contains a check titled "Eval config matches production config". It instructs Claude to compare the eval's system prompt, tool definitions, model version, temperature and any scaffolding with what actually runs in production, and to diff them explicitly. The checklist describes an eval that measures a different setup from the one being shipped as a very common failure mode: the eval says "fine" while production says otherwise.